A freelance market researcher named Tomás has a working agent in a container at home. A client across the country wants to call it a few times a week, and Tomás has no wish to rent and babysit a server that sits idle most days.

Tier 2 of the Claude Cookbook recipe "Hosting your agent" fits. It takes the Dockerfile already used for the Docker tier of the Python Claude Agent SDK research agent and runs it on Modal, a managed serverless host, through `modal.Sandbox`. Tomás gets a public HTTPS URL, scale-to-zero when nobody calls it, and no servers to manage. The agent code and HTTP interface don't change.

One risk comes with it: the URL is public. Anyone who has it can spend his Anthropic API budget unless it is protected, which is why the recipe guards this tier with a per-deploy bearer token.